**Q: What state-specific things does the termination-review skill look up before a firing is finalized?**

Step 3 of the `termination-review` skill, part of the employment-legal plugin in Anthropic's claude-for-legal repository, tells Claude to research four areas for the employee's jurisdiction before the termination plan is finalized. They are final-pay timing, payout of accrued paid time off (PTO), notices required at termination, and mass-layoff or plant-closing notices. The instruction that closes the list is short: "Cite primary sources. Verify currency." In other words, each rule needs a primary-source citation and a check that it is still in force. The skill does not store these rules, so the research is done fresh at the time of each review.